Priya is writing a small Model Context Protocol (MCP) client and has copied the same block of bookkeeping fields into every request type by hand. She wants one shared base type.

The MCP specification version 2026-07-28 already defines it: `RequestParams`, the common params for any request. It has a single field, `_meta`, which is required and has the type `RequestMetaObject`. `_meta` is where clients and servers attach additional metadata to their interactions.

```ts
interface RequestParams {
  _meta: RequestMetaObject;
}
```

Since `_meta` is not optional, Priya fills it on every request. Inside it, the protocol version and the client capabilities are required, and clients SHOULD also send client info unless configured not to:

```json
{
  "_meta": {
    "io.modelcontextprotocol/protocolVersion": "2026-07-28",
    "io.modelcontextprotocol/clientInfo": {
      "name": "ExampleClient",
      "version": "1.0.0"
    },
    "io.modelcontextprotocol/clientCapabilities": {}
  }
}
```